The `claude_code.llm_request` span in Claude Code's OpenTelemetry traces (beta) gains three text attributes when detailed beta tracing is active and `OTEL_LOG_USER_PROMPTS` is set. `system_reminders` holds the text of the system reminders among the request's new messages. `system_prompt_preview` holds the first 500 characters of the complete system prompt sent with the request. `response.model_output` holds the text of the model's response. Detailed beta tracing requires `ENABLE_BETA_TRACING_DETAILED=1` and `BETA_TRACING_ENDPOINT`, plus allowlisting for interactive CLI sessions, and is meant for debugging. These attributes aren't in the stable span schema and are truncated at the content limit, 60 KB by default.